A contractor documenting a client's customer support bot finds system messages meant to apply to one turn and then go quiet, and he needs to record the header that belongs to that behavior. These are turn-scoped system messages, a beta on the Claude API. When `clear_at` is set to `next_user_message`, a system message renders for the current turn only and then remains in history at no token cost. The header for the beta is:

```
mid-conversation-system-clear-at-2026-08-21
```

It begins with the same `mid-conversation-` prefix as the header for per-message effort, `mid-conversation-output-config-2026-07-01`, but the two are separate betas. Anthropic listed both in its Claude changelog entry of September 1, 2026.